**Worked Example: A Leadership Summit Run Through the RSVPify Connector**

RSVPify, an event operations platform, offers a connector for Claude. Four example prompts from its Claude marketplace listing can be read together as stages in the life of an event.

**Stage 1: the event page.** The organizer asks for a branded site: "Create a new event website for our Q1 leadership summit on March 12 in Chicago, brand-fetched from acme.com, with a two-question RSVP form." One sentence supplies the date, the city, the web domain from which branding is fetched and the size of the form.

**Stage 2: the guest list.** A CSV file is attached, and the request reads: "Import the attached CSV of 972 guests into the Leadership Summit event. Tag anyone from Acme's exec team as VIP and seat them at the head table." Importing, tagging and seating are combined in a single prompt.

**Stage 3: the campaign.** For new registrants, the example has Claude draft a welcome email. Recipients are chosen by two conditions: they registered in the last 48 hours, and they are traveling from New York.

**Stage 4: the wrap-up.** The reporting example is: "Give me a wrap-up for the Leadership Summit – attendance, top registration questions, dietary requirements, and revenue". The listing files this prompt under generating a custom report or wrap-up, and the organizer names the four subjects the report should cover.